`connect-token` is the one item in `data/` that you don't copy when moving a Claude Enterprise MCP tunnel's certificate authority (CA). The move applies only if the first Docker Compose host is removed while added hosts using its certificate stay. Copy the rest of `data/` to an added host with the same owner and mode, delete any transfer copy, and keep your backup of `data/`. Next, move the daily renewal to that host and create both containers again there. Check that the CA is on the new first host before deleting `data/` on the departing one.